Two components come included with the Claude marketplace plugin that arranges supplied MIDI notes into instrumental audio. The connection to megascenes.com is provided by the component called Music Generator Megascenes. Alongside it sits `midi-arrangement-megascenes`, which applies when someone wants MIDI notes they have supplied arranged as an instrumental piece. The plugin that contains this pair is Music Generator.